**If I tweak the tools for one Claude Managed Agents session, will my teammates' sessions on that same agent pick up the tweak?**

Not if you use a session-level override. From June 30, 2026, the call that creates a Claude Managed Agents session could override the agent's configuration by passing `agent` with this type:

```
type: "agent_with_overrides"
```

The override could replace the model, the system prompt, the tools, the MCP servers or the skills. It applied to that single session only, and the agent itself was unchanged, so sessions your teammates start from the agent aren't affected by your replacement tools.